# Two engineers read an MCP server's logs

Priya and Tom had enabled workload authorization grants, the beta Claude Managed Agents feature in which an agent authenticates to an MCP server as itself through a `wag` credential in a vault.

**Tom:** I started twenty sessions of the triage agent. Should I expect twenty access tokens?

**Priya:** One. A token belongs to a pairing of agent and credential, and every session of that agent on that credential shares it. Anthropic asks for it the first time a call needs it.

**Tom:** And when does it ask again?

**Priya:** When the token gets close to expiry, or when the server answers with a 401.

**Tom:** One of those sessions has an inline agent, and there's an outcome evaluation too. I can't find separate tokens for them.

**Priya:** They have none. Both use the token of the session's agent.

**Tom:** So what could make lots of token requests fail together?

**Priya:** Each organization has a per-minute limit on the grants that Anthropic signs. Go over it, and calls that need a new token fail until the following minute.

**Tom:** How do we confirm that the billing agent is set up properly? It shares the vault.

**Priya:** It still gets its own token. Send its session a message that can only be handled with one of the server's tools, and confirm the tool call if approval is needed. Then look through the session's events for `agent.mcp_tool_result` with the tool's output. This server keeps logs, so finish by checking that the call shows up under the billing agent.